**Q: Can a SEP be accepted on a strong written argument alone, or do I need code?**

You need a working prototype. A Specification Enhancement Proposal (SEP) for the Model Context Protocol (MCP) can't be accepted without one.

The requirement comes from the MCP design principle "demonstration over deliberation." MCP values working implementations over theoretical debates, and it gives more weight to evidence from real usage than to hypothetical arguments. Contributors are encouraged to prototype rather than design by committee. Build the prototype, and if you have evidence from real usage, include it, since this principle favors that kind of support.